**Staying Code-only in Claude Desktop 3P**

An organization that earlier turned off chats and tasks and left just Code on has nothing to change to stay that way. Its members continue with Code alone in current Claude Desktop versions, and there is no deadline after which chats and tasks turn on. The Enterprise Admin Console honors those earlier settings as long as nobody has saved the **Unified Claude** switch, which controls the experience that merges chats and longer tasks.